An `org:admin` OAuth token exported as `ANTHROPIC_AUTH_TOKEN` can be passed over by the Anthropic SDK or the `ant` CLI even though it is set correctly. This happens when an API key is present in the same shell, because the key wins if both exist. On Admin API endpoints that reject API keys, such as service accounts, the wrong credential is then sent. The fix is to leave `ANTHROPIC_API_KEY` unset wherever bearer authentication is intended.